The TypeScript call `client.beta.promptCaching.messages.create(...)` can throw `TypeError: Cannot read properties of undefined (reading 'messages')`. This typically happens once the Anthropic TypeScript SDK has been upgraded, or when a developer follows an outdated code example. Prompt caching on the Claude API is available on `client.messages`, so dropping the beta prefix gives the correct call.

```typescript
// Can throw the TypeError
client.beta.promptCaching.messages.create(/* ... */);

// Correct call
client.messages.create(/* ... */);
```